# Troubleshooting: "blocking because Git Bash wasn't found" in Claude Code

**Symptom.** On Windows without Git Bash, a tool call or an injected command is blocked with this text in the error:

```text
blocking because Git Bash wasn't found, so only exit code 0 or 2 counts as this hook's verdict.
```

Before v2.1.309, the message read `blocking because Git Bash wasn't found and this hook doesn't set "shell" to "powershell", so only exit code 0 or 2 counts as its verdict.`

**Cause.** A shell-form command hook (one run through a shell) on `PreToolUse`, `PermissionRequest`, or `PreSkillShellCommand` failed or timed out with `onFailure` unset. In this setup, every exit code other than 0 or 2 is a failure, even if the hook printed JSON that doesn't deny the call. The debug log shows why it failed.

**Fixes, by kind of hook:**

- *Written for Bash.* With no `shell` set, the hook runs in PowerShell and can fail there. Install Git for Windows, or set `CLAUDE_CODE_GIT_BASH_PATH` if Git Bash is somewhere Claude Code doesn't find it, then start a new session.
- *Shouldn't stop anything when it fails.* Add `"onFailure": "continue"`.
- *Exits 1 to warn, but must block on a crash.* `"continue"` lets the call through on exit code 1 in both cases. Use `"onFailure": "block"` and exit 0 for warnings. On `PreToolUse`, print the warning to stdout as the `systemMessage` field of one JSON object.
- *Runs one `.exe`, not a `.cmd` or `.bat` file.* Switch to exec form, with the program in `command` and its arguments in `args`, so no shell is involved. Add `"onFailure": "block"`; otherwise the call can proceed when the program fails, is missing, or times out.

`"onFailure": "block"` requires v2.1.295 or later.